**`latest_version_id` on a pinned plugin**

In the Claude Enterprise Plugins API, `latest_version_id` points to a plugin's newest version, while `served_version_id` points to the version members receive. When an organization-owned plugin is pinned (`served_version_pinned: true`, meaning fixed to a chosen version), a new version uploaded through the API or stored by a Git synchronization is saved and moves `latest_version_id` forward. Members do not get that version until someone chooses it. A release pipeline can use this gap to upload every build, test it, and promote it afterward.